`mcp-tunnel-setup` is the name used to select a failed setup Job and its objects when cleaning up a Claude Enterprise MCP tunnel install called `mcp-tunnel` on Kubernetes. If the Job or its pods remain during the credential deletion step, remove them:

```bash
kubectl delete job,sa,role,rolebinding,netpol -n mcp-tunnel \
  --field-selector metadata.name=mcp-tunnel-setup
```

With Argo CD, an object may stay. In that case remove its `argocd.argoproj.io/hook-finalizer` finalizer, for example with `kubectl edit`.